**Q: Isn't sharing in the Zoom Video SDK limited to broadcasting a whole monitor?**

It's broader than that. The Zoom plugin's Windows Video SDK guide (`anthropics/knowledge-work-plugins`) shows four start methods on `IZoomVideoSDKShareHelper`, which you get from `getShareHelper()` on the root `IZoomVideoSDK`: `startShareScreen(monitorId)`, `startShareView(hwnd)`, `startShareComputerAudio()` and `startSharingExternalSource(source)`. `stopShare()` ends sharing. To check state, use `isOtherSharing()` and `isSharingOut()`. Locking is handled by `lockShare(lock)` and `isShareLocked()`, and `enableMultiShare(enable)` switches multi-share on or off. The share helper is also the route to the whiteboard, because `getWhiteboardHelper()` lives on it and returns an `IZoomVideoSDKWhiteboardHelper*`.